**`inline_agents` turned off twice**

`inline_agents` appears under both `subagents` and `workflows` in the `multiagent` block of Claude Managed Agents (beta). Disabling both confines a lead agent to its listed agents, and each `predefined_agents` list then needs at least one entry or the request fails with a 400 error.

```json
{
  "type": "multiagent_20261001",
  "subagents": {
    "type": "enabled",
    "inline_agents": { "type": "disabled" },
    "predefined_agents": ["agent_01J8XkN5uT3vHpLqRfWdY2"]
  },
  "workflows": {
    "type": "enabled",
    "inline_agents": { "type": "disabled" },
    "predefined_agents": ["agent_01Lm4cV8yQ2tNs7XbKdR5h"]
  }
}
```

Listed agents can be limited by declaring only the MCP servers they need, a method that doesn't work for inline (unsaved) agents. Amazon Bedrock doesn't offer the `multiagent_20261001` type.